Screenshot understanding, document analysis, and computer use were the targets of an image change in Claude Opus 4.7, released April 16, 2026. The long-edge maximum, previously 1,568 pixels, became 2,576 pixels. Developers do nothing to enable it, as support is automatic and needs no beta header, but image token consumption might reach up to about 3x that of prior models. Anthropic calls this capability high-resolution image input.